**No automatic stop when you pay per token**

Marek runs infrastructure for a small firm and has set up Claude Code with an API key from the company's cloud account. He assumes that a very long session will eventually cut itself off with a warning, so he has not told his team to watch their usage.

That assumption is wrong for this kind of sign-in. Claude Code with an API key is pay-as-you-go, whether the key comes from Console, Bedrock, Vertex, or Microsoft Foundry. Usage is billed per token to that cloud or Console account. There is no hard stop, and the account is charged for whatever it uses.

The "limit reached" message belongs to people signed in with a Claude Enterprise seat. Marek's team should instead check their running spend for the current session with the `/cost` command.